A tabletop role-playing app has campaigns that run for weeks on Claude Haiku 5.5. The developer wants to move to Claude Sonnet 5.6 and rewrite the system prompt in the same release, including for campaigns in progress.

Running campaigns are the risk. The Messages API prefix check on Claude Sonnet 5.6 requires that the system prompt, tools and messages before a returned `thinking` block be unchanged, and it also covers blocks from Claude Sonnet 5.5 and Claude Haiku 5.5. When migrating from either model, system prompt and tool changes belong in new conversations.

A running conversation that needs an edit, or already has one, can be finished on the current model. Alternatively, drop the failing blocks: send the `thinking-binding-controls-2026-08-01` beta header and, until the conversation ends, this `thinking` value:

```json
{"type": "adaptive", "block_binding": {"prefix_mismatch_behavior": "drop_block"}}
```

Dropping is a stopgap, because it can raise output tokens.